**We may switch off file content in Inference hooks. Will that break the rules we wrote around Purview labels?**

Rules that use only labels keep their input. In a file frame, the request your AI security server gets for a checked upload, `sensitivity_labels` doesn't depend on whether `content` holds the file. You can therefore allow or deny an upload from its Microsoft Purview labels alone.

With **Send file content** off, `content` can arrive like this:

```json
{ "type": "not_sent", "reason": "not_enabled" }
```

Whenever `content.type` is `not_sent`, decide from the rest of the frame according to your own policy. Anyone who can edit a file can change or remove its label, so account for that in the rule. File checks are in beta, and Inference hooks require Claude Enterprise.